Guide and Assist are two options on the pedagogy dial, the setting in Anthropic's legal-clinic plugin that decides how much the skills do for students. Guide is the default: the skill produces structure, students fill in the substance, and the skill gives feedback. With Assist, the skill produces the work product, and students review it, edit it and learn by seeing. The cold-start interview describes Assist as the fastest and least pedagogical option, and as good for high-volume clinics.